**We're adding Claude to a code editor. Users type what they need, like "fix this failing test" or "write a backup script." Which offering type is that?**

That is a coding assistant, a typical promptable offering on Claude Platform. The classification into promptable and non-promptable follows what end customers can do and what they receive. In a typical coding assistant they can describe any feature, fix, or script they like, and they get code and explanations in return. Both of your sample requests fit that pattern, since the user decides what Claude works on. If your editor feature behaves differently from the typical version, classify it by what your own users are able to do with it.